# Design note: why MCP deprecations are tied to specification revisions

SEP-2596 (Final, created 2026-04-17) made the specification revision the unit around which Model Context Protocol (MCP) deprecations are organized. Three choices show the pattern.

**One clock per revision.** The minimum deprecation window, the months a feature stays Deprecated before it can be removed, is counted from the release of the revision that deprecates it. The alternative was to count from the day each deprecation SEP landed, which would have given each feature a separate date. With the revision as anchor, all features deprecated together share one earliest removal.

**The replacement has to be there in that revision.** When a migration path names a successor feature, the successor MUST be Active, meaning part of the Current revision with no planned removal, in the revision where the deprecation takes effect. It need not be older than the deprecation, since both MAY arrive in the same revision. A successor that lives only in `draft` is not enough, and until it leaves `draft` the old feature is not deprecated under the policy.

**Every record points to the revision.** Scheduling a deprecation produces four edits. `schema.ts` gains a `@deprecated` JSDoc tag, and the prose gains a notice, each citing the deprecation SEP and the revision in which the change takes effect. The deprecated registry, the page listing currently Deprecated features, gains a row that includes the revision. That revision's `changelog.mdx` gains an entry under "Deprecated".

To hold such entries, the policy introduced "Deprecated" and "Removed" as standing changelog headings. They sit alongside the Major/Minor/Other groupings and do not replace them.